Scores for an amateur curling league are published at `api.example.com`, and the league's Claude agent must read them to build standings. The volunteer developer's workaround is to download the scores by hand and paste them into each job, because the agent's cloud environment uses limited networking.

Claude Managed Agents (beta `managed-agents-2026-04-01`) lets an environment permit particular hosts while staying `limited`. The hostnames go in the array `config.networking.allowed_hosts`, in the body sent to `POST https://api.anthropic.com/v1/environments`:

```json
{
  "name": "restricted-env",
  "config": {
    "type": "cloud",
    "networking": {
      "type": "limited",
      "allow_package_managers": true,
      "allow_mcp_servers": true,
      "allowed_hosts": ["api.example.com"]
    }
  }
}
```

`allowed_hosts` sits inside `networking`, next to `allow_package_managers` and `allow_mcp_servers`, and it is not a top-level field. The league's sessions then use this environment by passing its ID as `environment_id`.